From January 6, 2027, a release channel moving back to a Claude Code release older than 2.1.353 won't move certain installations with it, and they keep their current version. Anyone who wants that older release can still get it with `claude install <version>`. The rule came with Claude Code 2.1.353 and covers native installs.